**Q: New to this. My continue request on a message thread has several messages, and one holds the output of an async tool call that finished late. Does it go last, since it's the newest thing?**

It goes first. That output is called a late result, and two placement rules apply on message threads, the Messages API beta enabled by the `message-threads-2026-08-12` header. Of the messages in the continue request, the first one holds the late result. Inside that message, the result comes ahead of any text, so a note or question in the same message follows it.

Correct placement doesn't guarantee that the thread takes the result. The request can still return a 404 with code `thread_not_found`, which you handle by replaying the conversation from your own copy in a new create request that includes the result.